A developer who wants Claude's reply to contain the summary without an introductory lead-in can say so directly in the prompt. The short instruction "don't preamble" is a sample of the kind of wording that constrains the output. Using such constraints, as part of writing summarization prompts that are clear and specific, heads the list of six best practices in "Summarization with Claude", a Claude Cookbook guide published in August 2024.